**Q: A teammate's script calls `client.beta.memory_stores.create(...)` without trouble, but on my laptop the Python client has no `memory_stores` under `beta` at all. What's different on my side?**

Upgrade to the latest SDK release, which is the fix when `client.beta.memory_stores` is missing from the client. That namespace holds the calls for memory stores in Claude Managed Agents, the public beta feature that keeps small text documents across sessions.

After the upgrade you have no header to set by hand, because the SDK adds `agent-memory-2026-07-22` automatically on all `client.beta.memory_stores.*` calls. Don't try adding `managed-agents-2026-04-01` to those calls as a workaround, since a memory store request with both headers returns a 400.